Seven fragments, the first of them empty, spelled out the search terms in Anthropic's example of Claude Opus 5.6 streaming a web search over the Claude Messages API. The splits ignored word boundaries: `" NY"` was followed by `"C to"`. Concatenated, they gave `{"query": "weather NYC today"}`. A handler that reads only the opening `content_block_start` event of the `server_tool_use` block finds `"input":{}` and no query. The fragments to collect are the `partial_json` values of `input_json_delta` deltas.